A wrong code in medical coding is "a billing and compliance event" rather than a typo, according to Uriah Israel, who said this single fact governs how his company builds. Israel is co-founder and CTO of Cainex, whose system reads medical records and produces codes that direct hospital billing. To do so it pairs agents with deterministic checks, an approach featured under the rule "Trust, but verify" in Anthropic's August 2026 "Claude Code guide for startups."